The Organization page of the Claude Console, at https://platform.claude.com/settings/organization, is one place to copy the Anthropic organization ID that goes into an AWS KMS key policy for customer-managed encryption keys (CMEK). The other is in claude.ai, on the **Organization and access** page under **Organization settings**. The policy uses the UUID without the `org_` prefix.